Local and remote session endpoints in the Compliance API retrieve sessions but offer no way to delete them, because both families are read-only. A remote session can still be deleted by other means, such as a user deleting the scheduled task that started it. From then on the remote session endpoints stop returning the session, and the Compliance API cannot recover its transcript. Only Claude Enterprise organizations can call these endpoints.